**My understanding is that with the GitBook plugin, Claude can open a change request and ask people to review it without me leaving the agent. Is that right?**

That's right. The relevant skill in the GitBook plugin for Claude is `cr-create`, which drives a GitBook docs review flow end-to-end from the agent, working through the GitBook MCP server. It creates the change request, pushes content into it, and requests reviewers. Pushing content covers two cases: updating a page that already exists and creating a new page. The plugin has a separate skill, `cr-review`, for the person on the reviewing side.